**Q: What does Claude Code do when my input plus the reserved output is too big for the context window? Resending the same thing seems pointless.**

An unchanged request would fail the same way, so Claude Code changes it. When a request is rejected because the input plus `max_tokens` exceeds the context limit, Claude Code retries with a reduced `max_tokens`.

It stops retrying and compacts the conversation instead in two cases:

- No reduction can fit, for example when the conversation itself nearly fills the context window.
- A retry can't shrink `max_tokens` any further.

Before v2.1.218, Claude Code could re-send a reduced request that still didn't fit, such as when the extended thinking budget exceeded the remaining context, until the retry budget ran out.